**Why an MCP server is missing in another project**

You connect an MCP (Model Context Protocol) server to Claude Code in one project, launch Claude Code in a second project, and find the server inactive. This is expected when the registration was tied to you and to the first project only, which `claude mcp add` reports with the words `local config`. A single registration that follows you across every project requires user scope, selected with the `--scope user` flag when you add the server.